Before a sprint planning meeting, Diego, an engineering manager, needs to know what a design review from Claude will look like and whether it will say what to fix first. His team has room for only a few changes.

The design-critique skill, in the Design plugin of Anthropic's anthropics/knowledge-work-plugins repository, defines a Markdown report. It opens with Overall Impression, a first reaction of 1-2 sentences on what works and the biggest opportunity. Usability, Visual Hierarchy, Consistency, Accessibility and What Works Well follow. The report ends with three ranked changes, each with why and how:

```markdown
### Priority Recommendations
1. **[Most impactful change]** — [Why and how]
2. **[Second priority]** — [Why and how]
3. **[Third priority]** — [Why and how]
```

Diego can take that closing list into planning, since its first item is the most impactful change.